**Error: forced tool use**

```text
Thinking may not be enabled when tool_choice forces tool use.
```

Seen on the Claude API as a 400 `invalid_request_error`, this message marks a conflict between two settings. The request enables extended thinking, the fixed budget set with `budget_tokens`, while `tool_choice` is `any` or a named tool. Changing `tool_choice` to `auto` or `none` removes the conflict.